"Our history handling is clean, so are we done?" asks the developer of a food-truck prep planner on Claude Haiku 5.5. The app never edits past turns, and it reads supplier prices from a server through the MCP connector.

One more step may be needed. Claude Haiku 5.5 has preserved thinking, so the Claude API's prefix check fails when `system`, `tools`, or an earlier message changes after a thinking block was produced. An append-only integration has three habits: replay assistant turns exactly as returned, build `system` and `tools` once per conversation, and add updates as new final messages that stay put. Code with those habits needs no change under two conditions. Nothing may rewrite its requests on the way, and code that uses the MCP connector must also pin each MCP server's tool list. The prep planner therefore pins the supplier server's tool list and confirms that its requests aren't rewritten in transit.